Wen is following the Model Context Protocol (MCP) chatbot lesson in Claude Academy's course "Building with the Claude API" on evenings after work. He has no mentor to review his code, so he wants a starting point and some way to compare his attempt against a working answer.

The Downloads section at the end of the setup lesson covers both needs. The starter project, `cli_project.zip`, is the chatbot that he builds on for the rest of that part of the course, and it includes a README file with setup instructions. He extracts it to his preferred development directory and opens his code editor in the project folder. The completed project, `cli_project_COMPLETE.zip`, is the finished version, provided for checking his work.